A marketing lead for a chain of bakeries has to present the autumn campaign to the owners. Last time they asked who the campaign was for, why those channels were picked and how anyone would know that it worked. He wants slides that answer those questions from the start. The Presentations & Slides Design - Automations.app plugin in the Claude marketplace includes a skill named marketing-strategy-deck. Its listing describes the skill as creating actionable marketing strategy and campaign presentations grounded in audience, objectives, channel choices and measurement. Audience addresses the owners' first question, channel choices the second and measurement the third, while objectives state what the campaign is meant to achieve. He adds the plugin with the "Add to Claude" button; the listing says that its skills are for PowerPoint, Google Slides and other decks.